**How to prepare a working folder for a competitor comparison in Claude Cowork**

The working folder is the folder on your machine that Claude Cowork reads its sources from and saves its results to. For a competitor comparison, set it up like this.

1. **Gather the sources in one place.** Drag in the competitor's pricing page PDF, their datasheet and your own positioning doc. A folder named `Competitive / Acme` might hold:

```text
acme-pricing-page.pdf
acme-datasheet.pdf
positioning-v7.docx
comparison-Q1.pptx
```

2. **Include last quarter's deck.** The file `comparison-Q1.pptx` above serves as a template: with it in the folder, Claude matches the slide structure and tone of your previous comparison.

3. **Grant access.** Give Claude access to the folder in the Claude desktop app.

4. **Request both deliverables by name.** End your prompt with a sentence such as this one:

```text
Output a PowerPoint deck for sales and an Excel workbook with the feature-by-feature matrix.
```

The two files do different jobs. Salespeople present the deck, and they filter the Excel matrix when a prospect asks about a single feature.

5. **Collect the results.** Claude writes the deck and the matrix back into the same folder that held the sources.

6. **Make a project if the work recurs.** When you track this competitor every quarter, create a project from the folder. The sources and your instructions then stay attached.